**`state_changes` must not be empty**

`state_changes` is the field of a `browser_state` block that lists events such as opened tabs and downloads in the Claude API's browser use tool (`browser_toolset_20260801`). An empty array, `"state_changes": []`, causes an `invalid_request_error`. "Nothing to report" is expressed by omission, either of the field or of the whole block. This block has no events, so the field is absent:

```json
{
  "type": "browser_state",
  "tabs": [
    { "tab_id": "tab-1", "title": "Documentation", "url": "https://example.com/docs", "active": true }
  ]
}
```